**Q: What's `connector_text`, and do I resend it along with the thinking blocks after a model switch mid-stream?**

A `connector_text` block carries the text that some responses have between tool calls. Whether you resend it depends on where it sits relative to the last `fallback` block, the marker that the Claude API's server-side fallback beta inserts when one model refuses and another continues.

Before that last `fallback` block, omit `connector_text`, `thinking` and `redacted_thinking` blocks from the assistant turn you send back. After it, keep them, as you keep every block there. Don't confuse `connector_text` with plain `text`: `text` blocks are retained wherever they appear. The trimming is needed only when the refusal came partway through a stream.